Anthropic Human Review can be required by **Policy for new workspaces**, the optional organization-wide policy in Enterprise Frontier Safeguards (EFS, beta on Claude Platform). The policy can demand either state, on or off, and you make the choice under **Who reviews flagged cases?**. The requirement governs new workspaces and doesn't alter existing ones. To reach it, select **Organization** at the top of the Data retention page in the Claude Console.